A Go developer at a travel agency has a helper that builds an `anthropic.MessageNewParams` for single calls to Claude, one hotel blurb at a time. Moving the work to a cheaper bulk job, he drops the helper's return value into each entry, and the types don't line up.

The Claude Message Batches API, which processes many Messages API requests asynchronously, has its own request type in the Anthropic Go SDK. The `Params` field of each batch request is an `anthropic.MessageBatchNewParamsRequestParams`, not an `anthropic.MessageNewParams`. Most fields are the same, so a second helper looks familiar:

```go
req := anthropic.MessageBatchNewParamsRequest{
    CustomID: "hotel-17",
    Params: anthropic.MessageBatchNewParamsRequestParams{
        Model:     "claude-opus-5-6",
        MaxTokens: 16000,
        Messages: []anthropic.MessageParam{
            anthropic.NewUserMessage(anthropic.NewTextBlock("Write a blurb for a seaside hotel")),
        },
    },
}
```

`Model`, `MaxTokens` and `Messages` keep their names, and the messages are still `anthropic.MessageParam` values.